**Q: My plan is lazy creation: when a customer sends their first message, I create their user profile and call Claude straight away with the new ID. Any problem doing that on Claude Models on Google Cloud (Google managed)?**

Timing is the problem. For this platform, the user profile, which represents your end customer, is created in an organization elsewhere, on the Claude API or Claude Platform on AWS. A new profile can take a minute or more to reach Claude Models on Google Cloud (Google managed), so a request sent immediately afterward may arrive before the profile does. Move creation earlier: create the profile when the end customer signs up, not just ahead of their first request.